Real City Map Design for Minecraft, a plugin by Pagespool on the Claude marketplace, has two components under the "What's included" heading of its listing. The first is "Pagespool for Arnis", which connects to api.pagespool.com. The second is named real-city-map-design-for-minecraft, and its description covers requests to bring a real place or a real map into Minecraft.